**We have one client with loads of ad accounts, and people on my team keep quoting different ROAS figures. My understanding is that client-setup in Whatagraph Marketing is meant to fix exactly that. Right?**

Yes. In the Whatagraph Marketing plugin for Claude, client-setup builds one view of a client's marketing in Whatagraph so that every answer uses the same numbers. It rolls many ad accounts into one source and puts spend next to revenue or leads. It also lets you define ROAS (return on ad spend), CPA (cost per acquisition) or CPL (cost per lead) once, so each metric has a single definition for that client.